# Case study: who handles what for one Slack channel

A company on the Enterprise plan uses Claude Tag in a Slack channel called `#launch-planning`. The Owner wants the project lead, Marco, to set up Claude there without receiving the Owner role, so Marco is named a channel manager. Channel managers are members of the Claude organization, are available on the Enterprise plan, and are named one channel at a time. A second channel would require naming Marco again for that channel.

In `#launch-planning`, Marco edits the channel instructions, sets the default model, adds repositories, and manages the credentials and plugins in the channel's bundle. His role ends there. The remaining settings at `claude.ai/admin-settings/claude-tag` stay with Owners, who can delegate most of them through the broader **Claude Tag Admin** permission.

When guests join the channel, the **How should Claude work in channels with guests** setting comes up. Marco passes the request to Dana, a Claude Tag admin, meaning her custom role includes that permission. Dana can set the channel's scope to **Restrict** or **Channel only**. If the team later asks for **Full access**, or wants the scope set back to **Inherit**, an Owner has to make the change.

Later, a colleague with access to the Analytics dashboard checks the channel at `claude.ai/analytics/claude-tag`. The selected period lies within the current month, so the **Spend by channel** table carries a **Billed** column and a **List price** column. The channel's usage was covered by a promotional credit, which explains the $0.00 under **Billed**, while **List price** shows that usage at its list price.